**Q: Someone changed the spending cap on one of our Claude API workspaces. Is there an audit event for that?**

Yes. The Compliance API activity feed, which you query with `GET /v1/compliance/activities`, has an activity type called `workspace_spend_limit_updated`. In the response schema it is the `WorkspaceSpendLimitUpdated` object, and it records that the amount of a workspace-level API spend limit was changed.

Keep it apart from its neighbors. Creating such a limit is logged as `workspace_spend_limit_created`, and deleting one is logged as `workspace_spend_limit_deleted`. A change to a per-member Claude Code spend limit amount is a different type, `workspace_member_spend_limit_updated`. To retrieve only the workspace-level amount changes, pass `workspace_spend_limit_updated` in the `activity_types[]` query parameter.